**Why ids appear beside every input under review**

Feedback on eval inputs arrives through chat, keyed to case ids, so the user must be able to see which id belongs to which input. The user also has to know what is being asked and how to reply, which is why both are printed. No input is left out or cut short, and tags are shown with each. In the `claude-api` skill's eval tooling, the page meeting these requirements is the inputs review page.